The wildcard `*` is accepted in Claude API `allowed_domains` and `blocked_domains` entries, which filter the domains that web server tools can reach, but only in the path that follows the domain. `example.com/*` and `example.com/*/articles` are valid. `*.example.com` and `ex*.com` are invalid because the asterisk sits in the domain itself. The API rejects an invalid domain format at request time with a 400 `invalid_request_error`.